A game writer finished the course AI Fluency: Framework and Foundations a while ago. Opening a second AI course, he sees a video on the same four competencies and considers skipping the entire lesson to save time.

He can save time on the video but should keep the exercise. In Claude Academy's AI Fluency for Creative Work course, the video in "The 4D Framework" lesson will be familiar to anyone who took Framework and Foundations, and those learners are welcome to skim it. The lesson's exercise, however, is new and specific to creative practice. It is recommended even for people who skip the video altogether, because the next lessons build directly on it. His best route is to skim or pass over the 12-minute video and then complete the exercise before moving on.